Last month a developer at an airline-crew rostering company could reach the company's original Claude Platform area without anyone inviting him. Now a separate area exists for a shift-swap assistant, he has no access to it, and he suspects that his account is broken.

Nothing is wrong with the account. The original area is the organization's default workspace, which has no member list of its own. Access to it follows each member's organization role. Additional workspaces work differently for him: organization users and organization developers don't inherit access and must be explicitly added to each workspace.

He needs to be added to the shift-swap workspace with a role such as Workspace Developer, which can create and manage API keys and use the API. Every later workspace requires the same step. Only organization admins and organization billing members get access to all workspaces automatically, as Workspace Admin and Workspace Billing respectively.